Reading a permission of an Anthropic RBAC Role means answering two questions: what it applies to, and what it grants there. The public-beta Anthropic Terraform provider answers the first with a `resource` object and the second with an `action` string, whose vocabulary follows the resource kind. An `organization` grant might carry `chat`, for instance, while a `connector_tool` grant carries `use` or `always_allow`. These pairs arrive in the read-only `items` list of the `anthropic_rbac_role_permissions` data source.